EFS stands for Enterprise Frontier Safeguards, a form of Zero Data Retention (ZDR) open to eligible organizations working with Claude's most capable models, for example Claude Fable 5.2. Under it, Anthropic keeps no prompts or responses. Sealed Safety Data, the encrypted record of prompts, responses, and model reasoning, goes to storage the customer owns. EFS is still in beta. Its availability falls under the organization's agreement with Anthropic, such as the Internal use only terms, the Commercial Terms of Service, and the Service Specific Terms.